**Looping over every outcome of a finished Claude batch (Rust)**

Output from a Message Batch is read one line at a time, each line carrying a `custom_id` and a `result`. In the Anthropic Rust SDK the loop header is `while let Some(line) = results.try_next().await?`, and `results` has to be a mutable binding. Timing matters too: wait for the Claude API to report the batch as ended, and only then obtain `results` from `batches.results`.

```rust
// batch.processing_status is now MessageBatchProcessingStatus::Ended
let mut results = batches.results(&batch.id).await?;
while let Some(line) = results.try_next().await? {
    println!("{}", line.custom_id);
}
```